A coding bootcamp instructor uses Claude in his course, and his teaching assistant forwards him an error that mentions too many keys. The instructor wants to know whether it refers to the whole school's organization or only to the workspace that the class uses.

The error code answers it. In the Claude API, `workspace_api_key_limit_exceeded` means that the workspace has reached its limit of active API keys. It arrives with HTTP status 400, and its `details` field is a `WorkspaceAPIKeyLimitExceededErrorDetails` object that repeats the code:

```
error_code: "workspace_api_key_limit_exceeded"
details: WorkspaceAPIKeyLimitExceededErrorDetails
  error_code: "workspace_api_key_limit_exceeded"
```

The forwarded error carries this code, so it concerns the workspace. Had the organization reached its limit of active API keys, the code would be `org_api_key_limit_exceeded`. Both errors use status 400, which means the status alone cannot distinguish them and the `error_code` value has to be read.